# Code review: an upload error handler for the Plugins API (Python)

A teammate submitted this Python function for a pipeline that uploads plugins through the Plugins API, which serves Claude Enterprise organizations only. `body` is the parsed JSON error response.

```python
def next_step(status, body):
    if status == 403:
        return "check key scope"
    if status == 400:
        return "fix the archive"
    if status == 503:
        return "upload again"
    code = body["error"]["details"]["error_code"]
    raise ValueError(f"unknown code {code}")
```

**The 403 branch is too narrow.** `sandbox_egress_restricted` is also a `403`. It means that the request came from a sandbox in which Claude runs code and that the sandbox has restricted network access. The fix is to send the request from outside the sandbox.

**The 400 branch blames the archive for unrelated problems.** `cmek_key_disabled` and `cmek_key_network_blocked` say that the organization's customer-managed encryption key is unavailable. `unsupported_charset` says that the `Content-Type` header names a charset other than UTF-8, ISO-8859-1, or US-ASCII.

**The 503 branch assumes nothing was saved.** With `registration_pending`, the files were stored, but the plugin's skills could not yet be made available to members.

**The final lines fail on new values.** New codes might be added, and an unrecognized one should be treated like its status.

```python
STEPS = {
    "sandbox_egress_restricted": "send from outside the sandbox",
    "cmek_key_disabled": "restore the encryption key",
    "cmek_key_network_blocked": "restore the encryption key",
    "unsupported_charset": "send no charset, or UTF-8, ISO-8859-1, US-ASCII",
    "registration_pending": "files stored; skills not yet available",
}

def next_step(status, body):
    details = body["error"].get("details") or {}
    return STEPS.get(details.get("error_code"), f"handle as HTTP {status}")
```

The revised version checks the code first and falls back to the status when the code is missing or unknown.